When customer-managed encryption keys at multiple Claude API organizations begin failing around the same moment, the fault could lie with Anthropic or a cloud provider. You might then get neither the usual key emails nor the webhooks. A key management service (KMS) that is down or timing out can also leave your endpoint silent, since being unavailable doesn't count as refusing. In either scenario, the organization webhook events (beta) at risk are `external_key.failed` and `external_key.recovered`.